# How to Prompt for the Claude Memory Tool

The memory tool on the Claude API gives Claude a `/memories` directory of files that last across conversations, with your application running each file operation. It is stable and requires no beta header. These steps show what to put in your prompt and what to leave out.

**1. Add the tool and skip the memory protocol.** When the tool is in `tools`, the API adds a memory protocol to the system prompt by itself. That text tells Claude to `view` its memory directory before anything else, to record status and progress while working, and to assume that its context window might be reset at any moment. You don't need to send it.

**2. Narrow what gets saved, if you want to.** A sentence in the prompt can guide what Claude writes to memory. This Python SDK request uses Claude Opus 5.6:

```python
import anthropic

client = anthropic.Anthropic()

message = client.messages.create(
    model="claude-opus-5-6",
    max_tokens=2048,
    messages=[
        {
            "role": "user",
            "content": "Help me respond to this customer service ticket. "
            "Only write down information relevant to customer "
            "follow-up preferences in your memory system.",
        }
    ],
    tools=[{"type": "memory_20250818", "name": "memory"}],
)
```

**3. Add a tidiness note only if clutter appears.** The tool description already tells Claude to keep the directory organized. If the files still become messy, reinforce it:

```text
Note: when editing your memory folder, always try to keep its content up-to-date, coherent and organized. You can rename or delete files that are no longer relevant. Do not create new files unless necessary.
```

**4. Build security into the handler.** Your application runs every operation Claude requests, which makes the safeguards your responsibility. They include validating every path against traversal and capping how large a memory file can grow.